A logistics company prototypes long route-planning reports on a laptop against the Claude API, then plans to deploy on Microsoft Foundry. The developer wants cut-off reports to continue and wonders which login each environment needs.

Resumable Messages, which continues a paused response with a resumption token, is in beta on both the Claude API and Microsoft Foundry. On the Claude API, the developer can sign in interactively with the CLI, and requests take their access token from that sign-in. Other credentials are possible there too. On a cloud platform, requests use that platform's credentials instead. Cloud platforms also have their own rules for Resumable Messages, and the developer should read them before deploying, because some of those rules prevent a lost token or a higher cost. These checks apply whether the application resumes by hand or lets the SDK resume for it.